# Worked Example: Filling In a Data Profile

The `/explore-data` skill from the data analyst plugin in Anthropic's knowledge-work-plugins repository has Claude report on a dataset in this format, with these sample figures:

```
## Data Profile: [table_name]

### Overview
- Rows: 2,340,891
- Columns: 23 (8 dimensions, 6 metrics, 4 dates, 5 IDs)
- Date range: 2021-03-15 to 2024-01-22

### Column Details
[summary table]

### Data Quality Issues
[flagged issues with severity]

### Recommended Explorations
[numbered list of suggested follow-up analyses]
```

Suppose four columns are 99.5%, 97%, 88% and 60% non-null. Under the skill's completeness score, the first is Complete (>99%, Green). The second is Mostly complete (95-99%, Yellow), so its nulls need investigating. The third is Incomplete (80-95%, Orange), which calls for understanding why and whether it matters. The fourth is Sparse (<80%, Red) and may not be usable without imputation of the missing values.

Next come the five accuracy red flags. Entries such as 0, -1, 999999, "N/A", "TBD", "test" or "xxx" are placeholder values. One value appearing suspiciously often points to a default. Data is stale when `updated_at` shows no recent changes in an active system. Ages > 150, far-future dates and negative durations are impossible values. If all values end in 0 or 5, round number bias suggests estimation rather than measurement.

For the last section the skill asks for 3-5 specific analyses. The Sparse column would fit "Data quality investigation on [problematic_column]". The other patterns are a trend analysis of a metric by a time column grouped by a dimension, a distribution deep-dive on a skewed column to understand outliers, a correlation analysis between two metrics, and a cohort analysis using a date column and a status column.